An epigenetics researcher has found a public DNA methylation dataset and a ChIP-seq dataset, and she is budgeting her week. Will the pipelines for them arrive ready to run, or will she be configuring them herself?

She will be configuring them. The nextflow-development skill in Anthropic's bio-research plugin picks an nf-core pipeline based on a study's library strategy, meaning its type of sequencing, but four of its suggestions are marked Manual. It suggests nf-core/chipseq for ChIP-seq, nf-core/methylseq for Bisulfite-Seq, nf-core/smrnaseq for miRNA-Seq and nf-core/ampliseq for Amplicon data. Each of these four requires manual setup following the nf-core documentation. The configs, samplesheet generation and documentation that make up full support cover only nf-core/rnaseq, nf-core/atacseq and nf-core/sarek.